**Connection pooler question from a DBA: we run PgBouncer 1.26. Does its pooling mode matter for an older self-hosted Claude Managed Agents release?**

It matters for 0.18.0 and earlier. Those releases can stall when they sit behind PgBouncer 1.26 or later running in transaction mode. If your rollback target is one of them and your pooler matches both conditions, version and mode, leave transaction mode as part of the rollback. This change lives outside the old release's configuration files, so returning to the pre-upgrade values files or Compose files won't make it for you. It belongs to the preparation that both rollback methods, redeploy and restore, have in common.